**Worked example: tracing a rebrand with Brand Voice search strategies**

Suppose a company has recently changed its brand and stores work in Notion, OneDrive and Slack. Tribe AI's Brand Voice plugin for Claude Cowork has a discover-brand skill for finding brand materials, and its search strategies apply to this case as follows.

**Step 1: Notion.** The skill sorts Notion queries into three kinds. For a recent change, the operational brand content group fits most closely: "rebrand", "brand update", "launch messaging", "press release template" and "social media guidelines". The direct brand searches look for the guidelines themselves, with "brand guidelines", "style guide", "brand voice", "tone of voice" and "messaging framework". The third group, sales and marketing content, adds "pitch deck", "sales playbook", "email templates", "value proposition" and "competitive positioning".

**Step 2: OneDrive.** The suggested searches are for "brand" files in shared OneDrive folders and for a "style guide" shared with the organization. According to the skill's tips, those shared folders may contain working drafts of brand materials, so a file found here might not be final.

**Step 3: Slack.** This is where the search strategies place informal brand discussions, decisions and evolving brand voice patterns. The search starts with channels such as #brand, #marketing, #brand-voice, #style-guide and #creative, and includes a check of channel topics and descriptions. Message queries such as "brand update" and "brand voice" then look for conversations about the change.